Long context prompting covers Claude prompts that contain large documents or data-rich inputs of 20k+ tokens. Its rule on ordering is to put long-form data at the top. The long documents and inputs go near the start of the prompt, above the query, the instructions and the examples. This placement improves performance across all models, including Claude 4.6 and later models and Claude Haiku 4.5.